**Q: "This session's spend reached the repository's PR Steward budget." Does that mean we're done for the month?**

No, this message concerns one session, and the repository's monthly spend limit has its own separate comments. The comment from Claude Code's PR Steward opens like this:

```text
Claude PR Steward stopped watching this pull request: this session's spend reached the repository's PR Steward budget
```

It means that the session working on your GitHub pull request reached the spend cap that's set for the repository. You can finish the remaining work yourself. Otherwise, add the `claude-pr-steward-watching` label to the pull request again, which starts a new session.